When Claude runs related work as several parallel threads, each thread can begin from the same guidance after a single setup step. The user writes that guidance one time, as the project's instructions. In the words of Anthropic's changelog from November 30, 2026: "Set the project's instructions once, and every thread starts with them." The feature being described is the new Claude Projects, in beta on Team and Enterprise plans.